# Troubleshooting: messages or sessions fail behind a gateway after Claude Desktop v19.28495.1

Claude Desktop v19.28495.1 (2026-12-15) changed several things that matter when traffic passes through a proxy or gateway. Match the symptom to its cause.

**Every message fails, yet Test connection passes.** This points to a breaking certificate change. From this release, sessions refused any trusted root or intermediate certificate that isn't marked as a certificate authority, or that is limited to another use. If your proxy or gateway relies on one, install a reissued certificate first, and remove the old copy afterward.

**The gateway rejects a beta value.** In third-party (3P) deployments, Claude Code began sending `per-turn-control-2026-07-01` with newer models. When that refusal makes messages fail, set `toolSearchEnabled` to `false`. The value is then left out, but tool search is switched off as well.

**Messages fail in Manual mode in the Claude tab.** For 3P deployments on a gateway or an Anthropic API key, the release let the provider check shell commands even while Auto mode is off. Commands that get flagged don't run, and requests carry details such as folder paths and a user name. Turn off `inferenceGatewayAutoModeServerChecks` and restart only if messages fail on a gateway.

**A session never starts.** In 3P deployments, when the app couldn't download the current Claude Code, it stopped falling back to any copy older than 2.1.308. If your network is blocking the download, allow `downloads.claude.ai`. On macOS and Windows, the offline installer is the other option.